Layered on top of basic search tools, programmatic tool calling improved results and reduced input at the same time. The feature, available on the Claude API with code execution tool version `code_execution_20260120` or later, has Claude call tools from code in a container. On agentic search benchmarks such as BrowseComp and DeepSearchQA, adding it raised performance by an average of 11 percent and used 24 percent fewer input tokens. Those benchmarks test multistep web research and complex information retrieval.